**When a gateway can't carry pre-release Claude Code features**

A pre-release capability in Claude Code can travel in two halves: an `anthropic-beta` value and a matching request body field. An LLM gateway, or the upstream behind it, may refuse one of these, and the operator may be unable to forward both. The fix is applied on the developer's side, so that Claude Code no longer sends the pre-release capabilities or their paired values. Some `anthropic-beta` values still go out afterward, so expect the header to persist. The setting is this variable:

```bash
export CLAUDE_CODE_DISABLE_EXPERIMENTAL_BETAS=1
```